Organizations that restricted Claude Code plugin marketplaces through `strictKnownMarketplaces` gained regex matching for file and directory sources on March 5, 2026, in version 2.1.69. The new option sat beside the `hostPattern` restrictions and was called `pathPattern`. Administrators could also attach their own organization-specific context to the end of the trust warning displayed before a plugin's installation. That text was configured in managed settings under `pluginTrustMessage`.